"If I ask Claude to look through this file, where does the file go?" A freelance translator asks this before working on a client's scanned manuscript, saved as a PDF on his laptop. He would like help checking and rearranging pages, and he wants to know where the work happens before he installs anything.

The Omitly plugin for Claude answers that question on its marketplace listing. Omitly is a set of free PDF tools that run on-device, meaning on the user's own computer. The listing marks the Omitly component "Runs on your computer" and states, "Your PDFs never leave your machine." By the listing's account, the manuscript stays on the translator's laptop while the tools find sensitive content or merge, split, extract and edit pages. He can add the plugin to Claude from claude.com/marketplace/plugins/omitly using "Add to Claude".